**Send a suggested prompt now, or edit it first**

A prompt suggestion in Claude Code can be sent as written or adjusted beforehand, and each choice was given its own key. To revise the wording, a user accepted the suggestion with Tab. To accept and submit in one step, the key was Enter, a behavior introduced on December 15, 2025 in version 2.0.70.